Claude Models on Google Cloud (Anthropic managed) launched on October 22, 2026 and split responsibilities between two companies. Anthropic operated the Claude API. The developer reached it through a Google Cloud project, Google Cloud IAM controlled who had access, and Google Cloud Marketplace handled billing. It is a distinct platform from Claude Models on Google Cloud (Google managed).